**Got a 429 just from switching models in Claude Code. I thought `/model` was purely local?**

It isn't always. Claude Code can send a minimal API request to verify the model you picked, and the API can refuse that request:

```text
API error: 429 <the server's explanation> · model not changed
```

You see this form after picking a model with `/model <name>`, or when an app connected to the session requests the switch, and the refusal has a cause with no dedicated message of its own, such as a rate limit or a server error. The middle of the line gives the HTTP status and the server's own explanation. As the ending says, the session keeps its current model.